**Wrapping Claude uploads in a helper: what are the input and return types?**

*I'm defining an interface around file uploads in our Java codebase and want the exact class names for the signature.*

In the Claude Java SDK, `client.files().upload(...)` takes a `com.anthropic.models.files.FileUploadParams` and returns a `com.anthropic.models.files.FileMetadata`. You create the parameters with `FileUploadParams.builder()`, supplying `.file(...)` and optionally `.expiresInSeconds(...)`.

The returned `FileMetadata` exposes `id()`, the ID used to reference the file from a message, and `expiresAt()`, an `Optional` that is empty when the file has no expiry.

```java
FileUploadParams params = FileUploadParams.builder()
    .file(Paths.get("/path/to/doc.pdf"))
    .build();
FileMetadata meta = client.files().upload(params);
```

These types belong to the Claude Files API, which is out of beta. Calling it through `client.files()` with no beta header requires SDK 2.56.0 or later.